**Making the organization sign-in mandatory in Claude Code**

An administrator who wants every Claude Code session to run under the organization's sign-in can't enforce that from the Enterprise Admin Console. Console settings reach a developer only for as long as a sign-in is active, which is about a month at most, and nothing in the console prevents choosing a different organization or never signing in. Enforcement needs something that covers all sessions on the machine, namely a small managed settings file. Before deploying it, note that Claude Desktop stops working on any computer that has this file.